**`io.modelcontextprotocol/subscriptionId` on MCP event streams**

`io.modelcontextprotocol/subscriptionId` is the correlation key that the core Model Context Protocol defines for subscription streams. In the Events extension (SEP-3415, created 2026-10-05), each `notifications/events/*` message includes it under `params._meta`, set to the JSON-RPC `id` of the parent `events/stream` request. A client uses the value to route notifications to the right stream, which matters most on stdio, where all streams share one stdout. This heartbeat belongs to the request with `id` 1:

```json
{"jsonrpc":"2.0","method":"notifications/events/heartbeat","params":{"cursor":"historyId_99850","_meta":{"io.modelcontextprotocol/subscriptionId":1}}}
```